Whether future projects can be staffed, and where the pressure points lie, are answered by two parts of a capacity plan in Anthropic's Operations plugin. Upcoming Demand marks each project as covered or a gap, next to its start date, end date and need in full-time equivalents (FTEs). Bottlenecks looks like this:

```markdown
### Bottlenecks
- [Skill or role that's oversubscribed]
- [Time period with a crunch]
```

The `/capacity-plan` skill's output template defines both.